**Email to a finance partner: why our model spreadsheet has a "per solved task" column**

Hi Dana,

You asked why I listed Claude Opus 5.5 as an affordable option when every one of its token prices, cache reads included, is double Claude Sonnet 5.5's. A price per token only describes what one token costs. It says nothing about how many tokens a job needs, or how often the job has to be redone. When a task fails, we pay for the tokens of the failed attempt, then for the retry, then for whatever the failure costs us downstream. A stronger model can also reach the answer with less work, which can cancel much of its per-token premium.

Anthropic measured this on its SWE-bench Pro subset, priced the way a customer is billed. The scores can't be compared with the public leaderboard. Effort is the setting that governs how much the model thinks.

| Model | Effort | Tasks solved | USD per solved task |
| --- | --- | --- | --- |
| Claude Sonnet 5.5 | `high` (default) | 87.6% | $0.11 |
| Claude Opus 5.5 | `low` | 87.4% | $0.12 |
| Claude Opus 5.5 | `medium` (default) | 92.8% | $0.22 |
| Claude Fable 5.1 | `high` (default) | 92.3% (single run) | $1.19 |

In the first two rows, the twofold price gap shrinks to about 7% per solved task, and the solve rates match inside run-to-run noise. In the last two, Opus 5.5 cost about a fifth of what Fable 5.1 cost per solved task, each at its default, with scores that also matched inside noise. Both of those models largely saturate the subset.

These are Anthropic's tasks, not ours, so the figures we budget from will be cost per completed task measured on our own traffic.